**Confirming that Claude's API calls use the service account**

The service's own audit log shows whether a call from Claude arrived under the intended service account, so an admin needs a call to look for. A small read is enough, such as sending `@Claude can you reach api.example.com? Try a GET on /health.` with the API's real host in place of the example. The message belongs in a new thread, inside a channel that the connector covers. Together, the read and the log check verify a Claude Tag custom connector.